Being eligible for prioritized handling and receiving it are separate matters on the Claude API, because requests beyond committed capacity fall back to standard tier. To detect eligibility for Priority Tier, including on a request that went over the limit, check whether the response has the `anthropic-priority-*` headers, such as `anthropic-priority-input-tokens-reset`. The check applies to requests sent with `service_tier="auto"` on a model covered by a commitment. Priority Tier is legacy, and commitments are no longer available to buy.